**Q: What's the tool surface for Plus AI MCP? I like to know exactly what a plugin exposes before I add it.**

Plus AI MCP, the Claude marketplace plugin for creating and editing PowerPoint presentations with Plus AI, exposes seven tools:

```
continue_presentation_agent_session
create_presentation
create_presentation_with_agent
get_presentation_agent_session
list_files
open_presentation
upload_file
```

Going by the names, two tools concern creating a presentation (`create_presentation` and `create_presentation_with_agent`), and two concern presentation agent sessions (`continue_presentation_agent_session` and `get_presentation_agent_session`). The remaining three are `list_files`, `open_presentation` and `upload_file`. The listing names the tools without documenting their parameters. Creating and editing presentations requires a connected Plus AI account with eligible access and uses Plus AI credits.